**Q: My Claude Code screen looks garbled and I want to redraw it, but the action is named `chat:clearInput`. Won't Ctrl+L wipe my half-written prompt?**

It won't. Despite the name, `chat:clearInput`, bound to Ctrl+L by default, forces a full screen redraw and preserves both your input and the conversation. The draft you were typing is still there afterward.

Claude Code has a second action with the same effect: `chat:clearScreen`, bound to Cmd+K by default, does the same thing as `chat:clearInput`. Both actions are available in the `Chat` keybinding context, which is the main chat input area, and those are the names to use for them in `~/.claude/keybindings.json`.